**Is there a size cap when Claude sends something from one of my Claude Code sessions to another? A big log dump never arrived and I saw no warning.**

There is: 1,048,576 characters for the serialized message. Claude Code refuses a cross-session message to another of your sessions on the same machine when it exceeds that limit, and the receiving session gets nothing. No banner appears in your terminal. The refusal lands in the sending session's tool result and names both sizes, beginning like this:

```text
Failed to send to api-worker: Message too large for cross-session delivery: the serialized message is 1,203,844 characters and the limit is 1,048,576.
```

Resending the same text fails the same way, so shorten or split it. Before v2.1.235, Claude Code reported oversized messages as sent.